**I run Claude Code in WSL and my editor on Windows. Do I have to configure the IDE extension's address by hand?**

You shouldn't need to. Claude Code auto-detects the right host address for connecting to the IDE extension by default, and that detection includes routing from WSL to Windows. If you do want to choose the address yourself, the environment variable `CLAUDE_CODE_IDE_HOST_OVERRIDE` replaces the detected host with the one you supply. Swap the placeholder for your real address:

```bash
export CLAUDE_CODE_IDE_HOST_OVERRIDE="your-host-address"
claude
```

With the variable unset, Claude Code goes on using automatic detection.